A ticketing platform for concert venues is building a review dashboard where engineers sort potential defects before a release. They would prefer a long, sortable list over a short one that hides real bugs. Claude Sonnet 5 does the reviewing, and this is the recommended prompt language for the job:

```text
Report every issue you find, including ones you are uncertain about or consider low-severity. Do not filter for importance or confidence at this stage - a separate verification step will do that. Your goal here is coverage: it is better to surface a finding that later gets filtered out than to silently drop a real bug. For each finding, include your confidence level and an estimated severity so a downstream filter can rank them.
```

The wording does two things. It has Claude Sonnet 5 surface uncertain and minor issues, which the model might hold back under a prompt such as "be conservative." It also attaches confidence and estimated severity to every finding, which gives the dashboard's filter the values it needs for ranking.